# Review comments on a team cheat sheet for Claude Code ultrareview

A teammate drafted these notes for ultrareview, the research-preview cloud code review in Claude Code:

```text
1. Start it with /ultrareview
2. Against develop: create a local develop branch first, then /code-review ultra develop
3. The base must be a branch name
4. For a PR, only the bare number works: /code-review ultra 1234
5. GitHub Enterprise Server repos: pass the PR number too
```

**Line 1.** Please list `/code-review ultra` here, because that is the command. `/ultrareview` is an alias for it when ultrareview is available to the account.

**Line 2.** The preparation step can go. Claude Code fetches the base branch from `origin`, so `develop` doesn't need to exist in the local clone. It is worth adding that a typo in the name yields an error suggesting the closest branch name.

**Line 3.** This is too narrow. A commit id or a tag is also accepted as the base, and the review then covers the changes on the branch since that commit.

**Line 4.** The example is right, but the restriction is not. For a pull request on `github.com`, the command takes `1234`, `#1234`, `PR 1234` or a pasted PR URL. The URL form has one condition: it must point to the repository in the current directory.

**Line 5.** This needs to be reversed. PR mode requires a repository on `github.com`. For a repository on a GitHub Enterprise Server instance, run `/code-review ultra` with no PR number, which reviews the local branch.